Having tried every speed-up he knows, the developer of a podcast show-notes generator on the Claude API opens Claude Platform's release notes and features overview. Both pages are long, and he can't tell which entries deserve attention.

A five-part test sorts them. A feature, model or setting is a candidate latency lever if it could mean fewer calls, a shorter time to first token (TTFT, the wait before the first piece of output arrives), fewer output tokens, faster output, or less time spent outside the model.

In the release notes, he reads the entries dated since the model his code now runs was released, and marks any that could have one of those five effects. Saving each page to a file and searching it beats reading it whole. Each find is only a candidate, so he reads its own page and tests it on his eval.